Service accounts are a Claude Admin API resource with three operations: `create`, `list` and `archive`. They live at `/v1/organizations/service_accounts`, appear in the Python SDK as `client.beta.organization.service_accounts`, and are run from the `ant` CLI as `ant beta:organization:service-accounts`. All three operations are OAuth-only: the request must carry an `org:admin` OAuth token in the `authorization: Bearer` header, and API keys are rejected.

```bash
ant beta:organization:service-accounts list   # needs an org:admin OAuth token
```